**Your own MCP server**

An MCP server is a way to connect Claude to outside services, and a developer can build their own. MCP is an open standard. Connecting Claude to outside services through a self-built MCP server is among the topics in Claude Academy's Build with Claude collection, which covers Claude Code, the Claude API, and agents at academy.claude.com/collections/build-with-claude.